The local session messages endpoint of Anthropic's Compliance API expires a walk's `page` tokens 24 hours after the first page, where a walk means one pass through the pages. A client finishes or resumes inside that window, or else restarts without `page`. The local session list behaves differently: it still accepts an older token but re-evaluates it against the current retention boundary, which can skip sessions. List walks should therefore also be completed within 24 hours.